**Q: To save tokens in our Claude Sonnet 5 coding tool, I was going to have it stop and check with the user constantly. Smart?**

The guidance runs the other way. To maximize both performance and token efficiency in a coding product on Claude Sonnet 5, pull three levers. Run at `high` or `xhigh` effort, the parameter that trades intelligence against token spend. Add autonomous features, such as an auto mode. Reduce the number of human interactions that your users have to make. Fewer check-ins put more weight on the opening message, so when you limit interactions, make sure the first human turn specifies the task, the intent behind it and the relevant constraints.